**Questions and answers: Claude Code response quality**

*Did Claude Code downgrade my model without telling me?*
Claude Code makes no silent changes to model versions. If answers feel weaker and no error is on screen, suspect conversation state first, since that is the usual cause.

*Can my own configuration hurt the answers?*
It can. A `CLAUDE.md` file that is large or outdated uses up context, the space available for the conversation, and can steer responses. Tool definitions from MCP (Model Context Protocol) servers have the same effects. `/context` shows how many tokens MCP tools use, and the `/doctor` checkup flags oversized memory files and unused extensions.

*Is `/doctor` the same as `claude doctor`?*
They differ in where they run and in what they do. `claude doctor` is a shell command that reports on your installation and is read-only. `/doctor` is a checkup run inside Claude Code that finds and fixes setup problems.

*Should I explain the mistake after a bad response?*
Rewinding usually gives better results. Press Esc twice or run `/rewind` to return to the point before the bad turn, then write a more specific prompt. Replying with corrections keeps the failed attempt in context, and later answers can anchor to it.

*Claude flagged a prompt injection in text I never supplied. What now?*
Check what the warning or refusal names. When it points at context that Claude Code adds automatically, and not at file or web content, run `claude update` and try again. A warning that repeats after updating should be reported; don't paste the flagged content back into the prompt. Sonnet 5 refused some requests the same way before v2.1.201.